**Q: We keep several workspaces in our Claude Platform organization, and my MCP tunnel's federation rule belongs to a non-default one. Will setup pick that up from the rule?**

You have to tell it. When the Workload Identity Federation rule is scoped to a workspace other than your organization's default, export the workspace ID before running the setup component:

```bash
export ANTHROPIC_WORKSPACE_ID=wrkspc_...
```

Without that variable, the setup component uses the default workspace. The choice also determines where a new tunnel lives: if you leave `TUNNEL_ID` unset so that setup creates the tunnel, it is created in the workspace that setup is using. This applies to the programmatic-access flow for MCP tunnels, currently in research preview.